**Q: Are the token overheads for Claude's computer use and browser use toolsets fixed, or do I have some control?**

You have control, because the overhead depends on which members (the individual tools in the toolset) are enabled. Disabling members through `configs` lowers the input token count for both toolsets. In `computer_toolset_20260801`, which adds about 4,500 input tokens by default, disabling `zoom` removes about 410 tokens.

The count can also go up. `browser_toolset_20260801` adds about 6,600 input tokens with default members and has four optional members; enabling all four adds about 880 tokens. The response's `usage` reports the exact count for whatever combination you send.